**How a `/model` selection reaches a specific Amazon Bedrock ARN**

A Claude Code user who picks Opus 4.7 in `/model` can have the request sent to Amazon Bedrock under one application inference profile ARN, while picking Opus 4.6 sends it under another. With the configuration below, `claude-opus-4-7` goes to the profile ending in `opus-47-prod` and `claude-opus-4-6` to the one ending in `opus-46-prod`. The mapping lives in the settings file as `modelOverrides`.

```json
{
  "modelOverrides": {
    "claude-opus-4-7": "arn:aws:bedrock:us-east-2:123456789012:application-inference-profile/opus-47-prod",
    "claude-opus-4-6": "arn:aws:bedrock:us-east-2:123456789012:application-inference-profile/opus-46-prod"
  }
}
```